**Exact text Claude gets from `list_tabs`? Including with nothing open.**

For Claude's browser use tool (`browser_toolset_20260801`), you return a `browser_state` block with the open tabs and the API formats it. The output starts with `Available tabs:`, and each tab then gets its own line, indented by two spaces, showing its ID, quoted title, and URL in parentheses. The suffix `(current)` goes on the active tab's line and on no other. With two tabs and the second one active:

```text
Available tabs:
  • tab_id tab-1: "Documentation" (https://example.com/docs)
  • tab_id tab-2: "Pricing" (https://example.com/pricing) (current)
```

If `tabs` is an empty array, Claude reads `No tabs available`. You don't write any of this text; a successful `list_tabs` result contains only the block.